No argument has to be set to list memory stores with the Anthropic Terraform provider. Five optional ones are available: extra beta header values (`betas`), a lower and an upper bound on creation time (`created_at_gte` and `created_at_lte`), a switch for archived stores (`include_archived`) and a cap on how many items are fetched (`max_items`). Together these make up the full argument list of the `anthropic_beta_memory_stores` data source.

```hcl
data "anthropic_beta_memory_stores" "defaults" {}
```